The `k12-lesson-plan-creation` skill in the GitHub repository anthropics/k12-teacher-skills specifies how Claude hands rendered Word documents to a teacher. All of them are presented together, and the lesson plan is attached last. The skill gives its reason: chat surfaces stack attachments newest-first, so the file attached last is the one that lands on top, and that file should be the lesson plan.